Not every modernization decision involves changing code. An organization may move a system unchanged or buy a product to take its place, and for those two choices the code-modernization plugin for Claude Code has no build command to run. According to the plugin's README, its analysis of the legacy system remains useful either way. The README's names for these options are Rehost (move as is) and Replace (buy a product).